**Q: Some of our older successful magic link logins have no `auth_method` at all, while recent ones do. Is our export dropping data?**

Probably not. On the `magic_link_login_succeeded` activity from the Claude Compliance API (`GET /v1/compliance/activities`), `auth_method` is optional, and it may be absent on activities recorded before the field was introduced. Gaps in older records are therefore expected. When present, the field states the method the user used to authenticate, and its value is "magic_link", "unspecified" or null. Write your code to handle four cases: each of the two strings, a null, and a missing key. The activity's `type` still tells you that the user signed in with a magic link email.